Reading her glossary server's logs, an engineer at a translation agency sees forty parallel jobs from the intake agent arriving with one access token, while the billing agent shows a different one. She suspects a caching bug.

This is how workload authorization grants, a beta feature of Claude Managed Agents available by request, allocate tokens. A `wag` credential lets an agent call an MCP server under its own identity, and each agent gets its own access token for each such credential. Every session of one agent that uses the credential shares that token, so forty intake sessions appear with one token. The billing agent gets a separate token even when both agents reference the same vault. Inline agents and outcome evaluations get no token of their own: both use the token of the session's agent.